Say that an Owner has created 20 setup tokens for one Claude Enterprise MCP tunnel over time, and all of them ran out after 1 or 7 days without being revoked. The tunnel is still full for that token type, since expiry doesn't take a token out of the count and only revoking it does. The per-tunnel token maximums are 20 for setup tokens and 20 for connect tokens.